A sales enablement manager knows his team writes from a playbook and a set of cold-email templates every day. He wants to know how much those working documents will count when the company's voice is pieced together from its files.

Tribe AI's Brand Voice plugin for Claude Cowork has a category for them. In its discover-brand source ranking, OPERATIONAL sources are the brand applied in practice: they show how guidelines manifest in real content. They receive a trust weight of 0.8, just below the 1.0 given to official brand documentation. Signals of this category are templates actively used by teams, sales playbooks with messaging guidance, email sequences with an established tone, and presentation templates with brand messaging. Listed examples include "Cold Email Templates Q4 2024", an "Enterprise Sales Playbook" and pitch deck templates in Google Slides.